Reviewing each draft by hand and sending corrections is one way to steer an agent toward a finished deliverable. Claude Managed Agents (beta) offers another for cases where "done" can be written down in advance: state the end result along with a way to measure quality, and the agent evaluates and reworks its output on its own until that target is reached or its iteration limit is used up. This feature is called an outcome, and it is set with a `user.define_outcome` event.